Priya, a platform engineer, is writing a Go tool that gives each team at her company its own Claude Code configuration. Out of habit she types `.New(` and then `.Update(`, and the compiler rejects both.

The service she needs in the Anthropic Go SDK (anthropic-sdk-go) is `client.Beta.Organization.ClaudeCode.ManagedSettings.RBACGroups`. It is a beta service that handles Claude Code managed settings per RBAC (role-based access control) group. Its four methods are `Get`, `List`, `Delete` and `Set`, and neither `New` nor `Update` exists on it.

`Set` is the method that writes a group's settings. `Get` reads the settings of one group by ID, `List` returns summaries across groups, and `Delete` sends a DELETE request for one group's settings. Priya replaces her create and update branches with one call to `RBACGroups.Set`, passing the context, the group ID and a params struct.